**Including finished sessions or filtering by directory in Claude Code's JSON list**

If a completed background session is absent from the JSON session list in Claude Code, ask for it explicitly by adding `--all` to `claude agents --json`. If the list holds sessions from projects you don't care about, narrow it to those started under one directory by passing `--cwd` followed by a path.

```bash
claude agents --json --all          # also completed background sessions
claude agents --json --cwd <path>   # only sessions started under <path>
```

Background sessions are the ones shown in agent view, which is in research preview.